**`.parse(` is everywhere. Which calls matter for `anthropic` 1.x?**

*Dozens of hits. Need a filter.*

Filter on the `stream=` argument. When upgrading the `anthropic` Python SDK from 0.x to 1.x, the `.parse(` calls that matter are the ones that pass `stream=`, which means this shape:

```python
messages.parse(stream=...)
```

Start from the literal search `rg -n -F '.parse('`, then read each call's arguments, including calls that span several lines, and keep those with `stream=`. Other parse methods only share part of a name with the SDK call. Pydantic's `.parse_obj` is unrelated and stays unchanged, and so does any use of `urllib.parse`.